Hana started a Claude Code cloud session from the browser on her office desktop, then left for the train with only her laptop. She builds web frontends for a ticketing company and now wants to tell Claude to use the newer date picker. She wonders whether the instruction has to come from the desktop.

It does not. Her session runs on a Claude Code self-hosted environment (public beta on Team and Enterprise plans), meaning her company's own infrastructure executes it, and the `claude` CLI can send it a follow-up from any machine where she is logged in with `claude auth login`. The machine that started the session is not required.

```bash
claude auth login
claude -p "use the newer date picker" --cloud <session-id>
```

The second command posts one message to the running session.